A request rejected with status 400 never produces a model reply, so the cause is worth finding before a release. If the request compels a tool call, seeds the assistant message with partial text, or adjusts token sampling, one of those choices may be responsible. The names for them are forced tool use, prefill, and sampling parameters, and each is among the settings that can trigger a 400 error on Anthropic's Claude Sonnet 5.6 (`claude-sonnet-5-6`). Other settings may fall under the same request requirements.